A master's student sent in his request for free Claude API credits in the middle of the month. His thesis experiments on alignment must start this week, and he keeps checking his inbox.

Nothing has gone wrong. Submissions to Anthropic's External Researcher Access Program, which supports high-priority AI safety and alignment research with free API credits, are reviewed on a monthly schedule: the first Monday of each month. Anthropic uses this schedule to keep the program sustainable. A mid-month submission waits for the next first Monday.

He doesn't have to delay his experiments, though. A pending application does not stop anyone from purchasing API credits in the interim, so he can buy credits and begin now. He should also know that unapproved submissions get no individual response.